**Helm sequence for an MCP tunnel correction with a setup-issued certificate**

The Helm sequence for correcting a Claude Enterprise MCP tunnel's domain or ID, when the setup component issues the server certificate, runs in a fixed order:

1. Prepare the `helm upgrade` command without running it (skip this with Argo CD).
2. Remove the stored domain.
3. Run setup immediately.
4. Wait for the rollout.
5. Restart the pods.

From step 2 until setup passes, new pods can't start. A research preview tunnel qualifies only on release 3.0.0 or later.